For each website rule applied to Claude in Slack, a landscaping-quote startup wants its weekly email to print the URL patterns. The template has a slot ready, yet the change records offer only a number such as 3.

That number is `path_pattern_count`, a field of Claude Tag's Activity Feed events `ccr_agent_proxy_rule_created` and `ccr_agent_proxy_rule_updated`. It says how many path patterns a domain entry has after the change. No rule event holds the text of a path pattern or path prefix.

The email can show the count and note when it differs from the previous event with the same `rule_id`. A pattern reworded in place leaves the count unchanged. To fill the slot with real text, read the domain entry, or the credential, with the Claude Tag API (beta, Claude Enterprise organizations only). A read-only credential's paths appear only in claude.ai.